`MessageParam\Content` is called `MessageContentParam` in the Claude API PHP SDK for API version `2026-10-21`, and the beta `BetaMessageParam\Content` is called `BetaMessageContentParam`. The types these classes define for the static analyzer PHPStan follow the new naming, so `ContentShape` turns into `MessageContentParamShape`. The classes live in `Anthropic\Messages`, and the beta ones in `Anthropic\Beta\Messages`.

```php
use Anthropic\Messages\MessageContentParam;              // was MessageParam\Content
use Anthropic\Beta\Messages\BetaMessageContentParam;     // was BetaMessageParam\Content
```